The director of a summer camp is deciding whether one add-on for Claude can handle all her outdoor questions: rain, heat, smoke, allergies and fire danger. She wants the full list of what it can display.

The Tomorrow.io Weather MCP App in the Claude marketplace offers eight widgets, which are interactive displays shown inside a conversation. Three concern weather: Weather Forecast, Weather Summary and Multi-Location Weather. Three deal with air quality: Air Quality Index (AQI), Multi-Location Air Quality and Pollutant Breakdown. Pollen Forecast reports pollen levels, and Fire Risk Index reports wildfire danger and wind conditions. Set against her list, weather, air quality, pollen and wildfire risk each have at least one widget. According to the listing, she asks a question in plain language and Claude renders the appropriate widget automatically.